**Two installs of our Claude Enterprise MCP tunnel live in the same Kubernetes cluster. One fingerprint check for the cluster covers both before a removal, yes?**

It doesn't. The inventory of certificate authority (CA) fingerprints that you take before removing an install is per install, not per cluster or host. Print the fingerprint for every install of the tunnel, including installs that share a cluster or host and installs that are stopped. On Helm, run the check with each install's own name and cluster context, so your two installs need two runs under their two names. On Docker Compose, run it from each install's own deployment directory. Record the results, because they decide which CAs must stay when the departing install's CA comes up for revocation.